Each time her consultancy forms a new team, Ingrid has to set up a matching set of people in the company's Anthropic organization and adjust it later. She would like the Rust onboarding service to do this for her.

RBAC (role-based access control) groups fit this job. The Anthropic Rust SDK manages them through the beta resource `client.beta().organization().rbac_groups()`. A new group comes from `create(RbacGroupCreateParams)`, which sends `POST /v1/organizations/rbac_groups`. An existing one is read with `retrieve(RbacGroupRetrieveParams)`, which sends `GET /v1/organizations/rbac_groups/{rbac_group_id}`. Changes go through `update(RbacGroupUpdateParams)`, which uses `POST` on `/v1/organizations/rbac_groups/{rbac_group_id}`.

```rust
// params: RbacGroupCreateParams
client.beta().organization().rbac_groups().create(params).await
```

All three methods return `BetaRbacGroup` when awaited, so one function can display the result of any of them.